**Recruiting tasks in natural language**

Emailing a candidate, viewing the data on a candidate or a position, and analyzing a hiring pipeline or workflow are all tasks that Breezy Hire users can complete by asking Claude in natural language. The integration that makes these requests possible is Breezy HR MCP, a plugin found on the Claude marketplace.